**Where server-held conversations are requested**

An agent that wants Claude Platform to hold its conversation between turns keeps calling the API it already uses to send messages. There is no API to list, read, or delete the held conversation. Starting and extending it both happen in ordinary Messages API calls. The feature is called message threads (beta, header `message-threads-2026-08-12`), and it applies to `/v1/messages` requests that include the `thread` parameter.